**Q: New here. I ran `/schedule` inside my local repo and got a setup note about GitHub. The code is already on my laptop, so why does it care?**

Cloud scheduled tasks in Claude Code (formerly routines, in research preview) run in the cloud and clone your repositories, which requires GitHub access. When you create one with `/schedule`, Claude checks whether your account has GitHub access for the repository you ran the command from. If it doesn't, Claude adds the setup note, which names how to grant access.

There are two ways to grant GitHub access. On Team and Enterprise plans, an Owner of your Claude organization has to turn on each method before you can use it, so you may need to ask an Owner first.